# How to keep a header hook's approval in Claude Desktop Auto mode

A skill, slash command, or sub-agent can declare a hook in its header, which is the `hooks` key of the file's frontmatter. With Claude Desktop 19.9903.1 or later, such a hook doesn't approve a tool call in **Auto mode**. It can still deny the call or ask. If you rely on the approval in SSH remote sessions, move it out of the header.

1. **Review what the hook approves.** In the header, the hook applies only after the skill or sub-agent starts. In its new place, it runs in every session that loads it.
2. **Split a hook that does more than approve.** Move only the approving part, and leave the part that denies or asks in the header. Some sessions run a plugin without its `hooks` directory, for example when the device gets its configuration from the Enterprise Admin Console.
3. **Put the approving part in its new place.** One option is the plugin's `hooks` directory, within the limits on plugin hooks, which aren't guaranteed to run on a host. The other is a settings file on the host. For managed settings, use the procedure "Add a key to Claude Code managed settings", because new managed settings can replace Claude Desktop's policy, including the sandbox.
4. **Delete the moved hook from the header.** After the skill has started, a leftover header copy runs instead of the plugin's copy, and the approval it gives doesn't count.